Changing an existing Managed Agents session resource, deployment, vault, vault credential or memory store involves a POST to the path that identifies the object, and neither PUT nor PATCH. Examples are `POST /v1/memory_stores/{memory_store_id}`, `POST /v1/vaults/{vault_id}/credentials/{credential_id}` and `POST /v1/sessions/{session_id}/resources/{resource_id}`. In the Anthropic Rust SDK, the beta method that issues this POST is named `update` on all five accessors.

```rust
// MemoryStoreUpdateParams
client.beta().memory_stores().update(store_params).await
// CredentialUpdateParams
client.beta().vaults().credentials().update(credential_params).await
// ResourceUpdateParams
client.beta().sessions().resources().update(resource_params).await
```